Behavior matching in Step 6 of a Claude Code Migration Kit migration asserts whatever the original program does, including its defective output. An agent that finds a crash or malformed output in the original therefore reproduces it in the translation, tags the location `BUG(port):` and includes a repro. Any fix waits for a flagged change after parity, kept as its own reviewable commit, since the port aims at fidelity. The kit's RULEBOOK.md template calls this the BUG rule.